Cowork users on Team and Enterprise plans, in organizations that show Chat and Cowork as separate options, should avoid granting Claude access to files that contain sensitive information. The precaution addresses prompt injection, an attack that plants instructions in content Claude reads in order to redirect it. Cowork is agentic and has internet access, and although Anthropic has added model training and content classifiers as safety measures, the risk remains above zero. Choosing which files Claude can reach is one of four precautions recommended to users.